In a hackathon judging call, two or three teams may put their screens up together. Yusuf, who is building the judges' Windows capture tool, needs to find every presenter and is unsure whether the attendee roster is the place to look.

For multiple sharers, the Zoom plugin's Windows Meeting SDK guide (anthropics/knowledge-work-plugins) says to call `GetViewableSharingUserList()` to get all sharing users. The method belongs to the share controller, `IMeetingShareController`. Share capture takes its user list from the share controller, whereas video capture takes it from the participants controller. The guide's own helper reads only the first entry, `GetItem(0)`, so Yusuf would loop over the whole list:

```cpp
IList<unsigned int>* sharingUsers = g_shareController->GetViewableSharingUserList();
if (sharingUsers) {
    for (int i = 0; i < sharingUsers->GetCount(); i++) {
        unsigned int userId = sharingUsers->GetItem(i);
    }
}
```